The `Anthropic` namespace supplies two things in the Anthropic C# SDK for the Claude API: the `AnthropicClient` class and the top-level options. It does not supply the platform clients. `AnthropicVertexClient`, for example, is in `Anthropic.Vertex` and arrives in a NuGet package of its own, as do the clients for Bedrock, Foundry and AWS.

```csharp
using Anthropic;        // AnthropicClient, top-level options
using Anthropic.Vertex; // AnthropicVertexClient (separate NuGet package)
```